**Test plan: verifying a middleware chain that includes refusal fallback**

*System under test.* A TypeScript service creates its Anthropic SDK client with three middleware, which are functions that run around each request. They are registered in this order: an outer recorder, the SDK's built-in refusal-fallback middleware, and an inner recorder. Each recorder appends "before" and "after" entries to a shared list. Requests go through `client.beta.messages`, the path that refusal fallback covers.

*Case 1: ordinary response.* The list should read outer "before", inner "before", inner "after", outer "after". Middleware executes in registration order and each one wraps its successor, so the outer recorder opens the sequence and also closes it.

*Case 2: non-streaming refusal.* Simulate a response with `stop_reason: "refusal"`. The refusal-fallback middleware should send the request again to the fallback model. The inner recorder should capture both the original request and the resent one. The outer recorder should not capture the resent request, because only middleware registered after refusal fallback handles it.

*Case 3: recorders both moved in front.* Register both recorders ahead of the refusal-fallback middleware and repeat case 2. Neither recorder should see the request to the fallback model. This case documents why the position of the inner recorder must not change.

*Case 4: streaming refusal.* Do not assert that a second request occurs. With streaming, the middleware is allowed to pass the refusal up to the application without resending, even though a fallback model is left. Assert that the application handles `stop_reason: "refusal"` itself.

*Case 5: middleware removed.* Without the refusal-fallback middleware in the list, it does not run, and the simulated refusal should reach the caller.